After a review of hundreds of documents finishes in Claude Managed Agents (beta), you may want to see how the agent organized the job. The agent did it by writing a workflow, a program that runs other agents and combines their results, and it can print that program for you. Hold the request until the run is over and the session status is `idle`. Wording such as "Print the workflow that you started the run with, word for word, in one code block. Do not start another run." works as the content of a `user.message`.